**Two profile changes that affect PHP clients built without a credential**

A mistyped profile name once went unnoticed in the Claude API PHP SDK, because a missing or invalid profile was skipped. Under the release for API version `2026-10-21`, when the credential lookup reaches `ANTHROPIC_PROFILE` and finds such a name, `new Client()` throws `Anthropic\Core\Exceptions\AnthropicException`. The second change concerns machines where nothing names an active profile. Older versions then used no profile from disk, whereas the new release falls back to the one called `default`. The file that selects the active profile is `active_config`.